**`app.callServerTool`**

`app.callServerTool({name, arguments})` lets an MCP app widget call another tool on the MCP server that serves it. It is a widget-to-server method of the `App` class in `@modelcontextprotocol/ext-apps`. The `build-mcp-app` skill in the `mcp-server-dev` plugin notes that a widget, which runs in a sandboxed iframe in the chat, cannot make network calls to arbitrary origins because of its content security policy (CSP). The skill's instruction for such calls is to route them through this method.

```js
app.callServerTool({name, arguments})
```